Anneliese builds an agent harness and wants to allow a website while inspecting the individual encrypted requests her agent sends there. A plain domain allowlist sees only the host. Anthropic Sandbox Runtime (srt) offers an experimental setting, `network.tlsTerminate`, for this. When it is set, HTTPS CONNECTs (the requests that open an encrypted tunnel through the proxy) are terminated in-process, so srt can see the decrypted requests and filter them through `network.filterRequest`, which library consumers set.

```json
{
  "network": {
    "tlsTerminate": {}
  }
}
```

Her runtime matters. TLS termination needs Node, or Bun 1.4 or later. If her harness runs on an older Bun, `SandboxManager.initialize` throws, so she should check her Bun version before turning the setting on.